**A fallback request that also trimmed history**

The primary model, Claude Fable 5.1, is unavailable, so a harness falls back to an older model that cannot read its `thinking` blocks, and it rewrites an early message in the same request. Although `prefix_mismatch_behavior` is `"error"`, the edit goes unmentioned in the response. Preserved thinking first tests whether the current model can read each block, and only blocks that pass are tested for an unchanged history. The unreadable blocks stop at the first test, leaving a single kind of finding from the Claude API: `model_binding_mismatch`.